`AgentCoreECRPolicy` is an IAM policy that LEARNINGS.md proposes adding to `infrastructure/lib/claude-code-stack.ts` in Anthropic's archived riv2025-long-horizon-coding-agent-demo. The CDK stack as written gives the AgentCore execution role no read permissions on ECR, the container registry, so each new deployment needs a manual inline policy. The proposed policy sits within the `agentCoreRoleName` block, attaches to `agentCoreRole` and allows three ECR actions on all resources:

```typescript
// Within the agentCoreRoleName block:
new iam.Policy(this, 'AgentCoreECRPolicy', {
  statements: [new iam.PolicyStatement({
    effect: iam.Effect.ALLOW,
    actions: [
      'ecr:GetAuthorizationToken',
      'ecr:BatchGetImage',
      'ecr:GetDownloadUrlForLayer',
    ],
    resources: ['*'],
  })],
  roles: [agentCoreRole],
});
```